**`pkill -P $$` and narrower patterns in Claude Code**

`pkill -P $$`, used together with a pattern, limits the match to child processes of the current shell. It is one of two ways past the refusal that Claude Code issues on Linux when a `pkill` pattern in a Bash tool call matches Claude Code's own process. The other way is a tighter pattern that matches only the intended process, such as the target binary's full path in place of a short substring.

```bash
pkill -P $$ <pattern>
```